A research lab's systems administrator wants Claude Code sessions kept out of `~/archive`. Several students have a symlink called `~/old` that points there, and she expects to have to list every such shortcut.

One `Cd` deny rule is enough. `Cd` rules control where the `/cd` command can move a Claude Code session, and a `Cd(<path-pattern>)` deny rule blocks matching targets. Deny rules check every spelling of the target, including each symlink hop it resolves through, so a rule written for one path also blocks targets that resolve to it:

```json
{
  "permissions": {
    "deny": ["Cd(~/archive/**)"]
  }
}
```

With this in place, running `/cd` to `~/old` is blocked too. To disable `/cd` entirely, she can use a bare rule, `"deny": ["Cd"]`. Either form applies only when a user runs `/cd`.